Some figures describe a whole version of a hillclimb eval and have no per-example rows behind them. Those summary-only numbers have a home in the hillclimb/v2 `state.json`, keyed by metric id:

```json
{ "id": "v1", "metrics": { "overall_rating": 7.5 } }
```

The entry takes effect only if `overall_rating` is absent from `examples[].results`. For anything found in those rows, the UI works the value out itself and disregards a number placed here. The field is the optional `metrics` map on a `Variant`.